**Q: What do the strings inside Claude Code's allow, ask and deny lists look like? Does each list have its own syntax?**

All three arrays use one format. A rule is either a bare tool name, `Tool`, or a tool name with a specifier in parentheses, `Tool(specifier)`, which narrows what it matches.

- `Bash` matches every Bash command.
- `Bash(npm run *)` matches commands that start with `npm run`.
- `Read(./.env)` matches reads of the `.env` file.
- `WebFetch(domain:example.com)` matches fetch requests to example.com.

The array a rule sits in determines its effect: `allow` approves, `ask` prompts and `deny` blocks.

```json
{
  "permissions": {
    "allow": ["WebFetch(domain:example.com)"],
    "deny": ["Read(./.env)"]
  }
}
```